**We call Claude through Google Cloud. Is structured outputs still beta there?**

*I also don't know whether it matters who manages our deployment.*

It's stable, not beta, under either arrangement. Structured outputs, which constrains Claude's output to a JSON schema, has stable status on Claude Models on Google Cloud in both forms: Anthropic managed and Google managed.

Those are two of the seven platforms listed for the feature, and all seven are stable:

- Claude API
- Claude Models on Google Cloud (Anthropic managed)
- Claude Models on Google Cloud (Google managed)
- Amazon Bedrock
- Amazon Bedrock (bedrock-runtime)
- Claude Platform on AWS
- Microsoft Foundry

Schema rules and response behavior do vary with the model version, since Claude 5.5 and earlier models and Claude Mythos Preview have their own differences.